**Q: Where's the error code when a customer-billed `/v1/messages` call gets rejected? And did I just pay for it?**

Read `error.details.error_code`. On `/v1/messages`, that field holds the reason a Linked billing request was refused, with values such as `user_profile_billing_not_authorized`, `user_profile_not_billable` or `linked_organization_spend_limit_reached`.

You weren't billed in the customer's place. In Linked billing, the Claude Platform OAuth beta that lets a customer's Claude organization pay for requests from your app, a request whose `billing_policy` has `bill_to` set to `"user_profile"` ends in one of two ways: the Claude API bills the customer, or it refuses the request. Charging your organization as a fallback never happens.